An online-shop plugin writes product descriptions and charges each merchant's own Claude organization. Its TypeScript backend and its PHP admin panel both dig through raw response bodies to learn why a charge was refused.

The Anthropic SDKs expose that value directly. For Claude Platform OAuth linked billing (beta), catch the error class for the HTTP status, such as `PaymentRequiredError` for a `402` in TypeScript or `PaymentRequiredException` in PHP, then read the code from it:

| SDK | Where the code is |
| --- | --- |
| Python, Ruby | `error_code` |
| TypeScript | `errorCode` |
| C# | `ErrorCode` |
| Go | `ErrorCode()` |
| Java | `errorCode()` |
| PHP | `getErrorCode()` |

If the plugin streams its replies, it needs one more check. The code `linked_organization_billing_unavailable` can also arrive inside a streamed reply, so handle it while reading the stream.